Ten model IDs are listed as supported for fallback credit, the Claude Platform beta that bills a retry's cached tokens at the cache read price after a refusal. Grouped by family, they are:

- Fable: `claude-fable-5`, `claude-fable-5-1`, `claude-fable-5-2`
- Mythos: `claude-mythos-5-1`, `claude-mythos-5-2`
- Opus: `claude-opus-5`, `claude-opus-5-5`, `claude-opus-5-6`
- Sonnet: `claude-sonnet-5-5`, `claude-sonnet-5-6`

The beta header value is `fallback-credit-2026-07-01`.